Three sister brands of an outdoor-gear group each have their own organization under one parent organization, and a developer is writing a shared roster tool for all of them. An older tool at the group reads all three with a single credential, so she expects a fresh one from claude.ai to behave the same way.

It won't. An Enterprise Admin API key created in claude.ai works for the creator's organization only. The older tool carries on because existing keys from claude.ai or the Claude Console that already work across all organizations keep that access. New cross-organization keys require the parent organization to be enrolled in Centralized Management and to include a Claude Enterprise organization. The group hasn't enrolled, so she has a key created in each organization and configures the roster tool to pick the matching key for each brand.